The infrastructure group at an architecture firm manages its own encryption keys, and its administrator wants the data stored for a Claude Workspace encrypted with one of them.

This is what `external_key_id` does in the Claude API's Update Workspace endpoint (`POST /v1/organizations/workspaces/{workspace_id}`). The field holds the ID of a customer-managed encryption key (CMEK) configuration, which is created with the External Keys API. Once it is set, data stored for the Workspace is encrypted with the referenced key. CMEK must be enabled for the organization before the field can be set.

```json
{
  "external_key_id": "ekey_01SDCCSbTxrXDpWc1phhtcfK"
}
```

The administrator should check the ID before sending, because the field is write-once. After a key is attached to a Workspace, it cannot be detached or replaced.